Rafael's team enables a Claude Code plugin for their whole project through the shared `.claude/settings.json`. He doesn't need it for his front-end work, but he has held off removing it, afraid that the change would end up in a commit and take the plugin away from everyone else.

Claude Code 2.1.71, released on March 7, 2026, removed that risk. It changed `/plugin uninstall` so that a project-scoped plugin is disabled in `.claude/settings.local.json` instead of by modifying `.claude/settings.json`. The change therefore doesn't affect teammates. On 2.1.71 or later, Rafael can run:

```
/plugin uninstall
```

The plugin is switched off for him through the local settings file, while the shared file stays as the team wrote it.